Suppose a Claude Managed Agents job uses `web_fetch` or `web_search` on a handful of sites that the developer can name ahead of time. Those sites belong in up to two places. On the tool itself, the field is `allowed_domains`. On the environment, when it uses `limited` networking, the field is `allowed_hosts`, and adding a host there also opens it to the sandbox where the agent's tools execute.